A coding assistant written in Python has grown a pile of bookkeeping code. One list gathers text fragments as they arrive from Claude, another glues together pieces of tool arguments, and a counter picks up token numbers. The developer maintains all three by hand.

That code is unnecessary with the `client.messages.stream()` helper in the Claude API Python SDK. The SDK itself assembles the text, the tool inputs and the usage, so they should be read from `get_final_message()` and not collected from individual events.

```python
with client.messages.stream(
    model="claude-opus-5-6",
    max_tokens=64000,
    tools=tools,
    messages=messages,
) as stream:
    response = stream.get_final_message()

tool_uses = [b for b in response.content if b.type == "tool_use"]
print(response.usage.output_tokens)
```

Here `tools` and `messages` are the assistant's tool definitions and conversation. The low-level form, `client.messages.create()` with `stream=True`, differs: it performs no final-message accumulation.